**Keeping URLs out of upload failures and logs**

An error's text can contain a URL, and a Claude connector must keep the upload URL and `requestState` out of results and errors. For that reason a TypeScript MCP server that receives files through the experimental `io.modelcontextprotocol/files` extension logs only an error's type. Anthropic's sample on `@modelcontextprotocol/server` 2.4.0 answers unexpected failures with a fixed message in a `complete` result marked `isError: true`. The one error class that it throws onward unchanged is `ProtocolError`.

```ts
if (error instanceof ProtocolError) throw error;
return {
  resultType: "complete",
  isError: true,
  content: [{ type: "text", text: "The tool failed. It might have done part of its work." }]
};
```